**Two teams, two Google Cloud variants, one feature request**

*So here's my situation. Our search team uses Claude on Google Cloud in the form Anthropic manages, and our support team uses the form Google manages. Both now want answers that show where in a document the information came from. Will one team be disappointed?*

Neither will. What both teams want is Claude's citations feature, which returns the exact passages from a supplied document that support each claim. Claude Models on Google Cloud exists in two forms, Anthropic managed and Google managed, and citations are supported on each. In both forms the feature is available through the Messages API and covers all models, so the two teams can also be on different Claude models and still receive cited responses.